**A chicken-and-egg problem in workspace creation**

Onboarding notes at a school-library recommendation service say to pick the encryption key while creating each new workspace. The company's AWS key policy names every workspace that may use the key, and following the notes now ends in an error.

On Claude Platform on AWS, selecting a customer-managed encryption key (CMEK) during workspace creation fails when the key policy lists workspaces. The reason is sequence: a policy can't list a workspace that doesn't exist yet.

The notes need a different order:

1. Create the workspace without the key.
2. Add the new workspace to the key policy.
3. Attach the key to the workspace.

This cause applies to key policies that list workspaces. For a policy that doesn't, the thing to check after a failed attach is whether the `aws:SourceArn` condition matches the workspace's ARN.